`store.database_url` (`CMA_STORE__DATABASE_URL`) is the PostgreSQL connection string of a self-hosted Claude Managed Agents server. It has no default and is required when `store.backend` is `postgres`. A related setting, `store.control_database_url` (`CMA_STORE__CONTROL_DATABASE_URL`), is the connection string for the server's own upkeep connections, such as its heartbeat. Left unset, it takes the value of `store.database_url`. Neither setting applies with the `memory` backend.